**Q: How do I rein in hooks in Claude Code? I care about where HTTP hooks send requests, and about people running hooks we never shipped.**

Those two concerns map to two settings. `allowedHttpHookUrls` limits which URLs HTTP hooks can target. It can go in any settings file: user (`~/.claude/settings.json`), project (`.claude/settings.json`), local (`.claude/settings.local.json`), or managed.

`allowManagedHooksOnly` covers the second concern by making Claude Code run only the hooks your organization deploys. That key is managed-only, so it has to be part of the settings the organization deploys. An individual developer can limit HTTP hook URLs in their own files, but restricting Claude Code to the organization's hooks is done in managed settings.